**Still refused seconds after the customer raised the amount**

Refusals can continue briefly after a customer increases what an app may bill them each month, since the new value takes roughly one minute to take effect. Raising the amount and removing it are the customer's two ways to end refusals early. Otherwise the refusals run until the next month starts, measured at 00:00 UTC on its first day. This timing belongs to the per-app spend cap in Linked billing, which is in beta on Claude Platform.